**Q: In the Claude platform's beta Connector Requests API, the "resolved by" type always describes a user, correct?**

No, a user actor is only one of two possibilities. The type is named `BetaConnectorRequestResolvedBy`, and it is a union of two actor types:

```
BetaConnectorRequestResolvedBy = BetaConnectorUserActor or BetaConnectorAPIActor
```

A value of this type is either a `BetaConnectorUserActor` or a `BetaConnectorAPIActor`. The Connector Requests API is the one an organization uses to list, retrieve, approve and deny members' requests for directory connectors. Code that reads a `BetaConnectorRequestResolvedBy` value should handle both variants instead of assuming that it will always receive a `BetaConnectorUserActor`.